The source-management skill in Anthropic's Enterprise Search plugin includes a default priority for general queries, used when the query type is unclear. Its six positions are chat (highest volume, most real-time), email (formal communications), cloud storage (documents and files), wiki or knowledge base (structured knowledge), task tracker (work items) and CRM (customer data). Like the skill's other priority orders, it weights results and is not a basis for skipping sources.